An engineer on a solar-panel quote generator has filled in a Claude Console federation rule from memory of what SPIRE "should" put in its tokens. She has never looked at a real one, and her plan is to wire up the SDK and see whether it fails.

A faster check comes first in Workload Identity Federation: fetch a JWT-SVID (SPIFFE's signed identity token) straight from SPIRE Agent and decode its payload before integrating the Anthropic SDK.

```bash
spire-agent api fetch jwt \
  -audience https://api.anthropic.com \
  -socketPath /run/spire/sockets/agent.sock \
  -output json \
 | jq -r '.[0].svids[0].svid' \
 | jq -rR 'split(".")[1] | gsub("-";"+") | gsub("_";"/") | @base64d | fromjson'
```

The printed claims should match what the federation rule expects. The command has to run as an attested workload, or it returns `no identity issued`. A team on a SPIFFE implementation other than SPIRE fetches the JWT-SVID with that product's CLI or Workload API client and decodes the payload identically.